Priya is reviewing a colleague's port of a Python library and finds a loop that never seems to do anything. She wonders whether it can simply be deleted.

A recorded case comes from run1-toml, the first dogfood run of Anthropic's code-migration-kit-with-claude-code, which ported `encoder.py` from toml 0.10.2 to TypeScript. Its difference report compared Translation A, which followed the rulebook, with Translation B, a scratch baseline. Row 10 covered the flatten loop in `TomlArraySeparatorEncoder.dump_list` (py:257-265). A ported the loop 1:1, and B replaced it with a plain single-pass loop.

The report ruled "rulebook right", meaning that A's answer won, because the loop is not truly dead. In Python a subclass may legally override `dump_value` to return an array, and the loop consumes that array. B's removal foreclosed this. Priya should therefore check whether a subclass could reach her loop before she deletes it.